The Holiday 2026 usage promotion, under which Claude usage goes twice as far from December 21, 2026 to January 3, 2027, survives some plan changes but may not survive others. Switching between Pro, Max and Ultra keeps the offer in place. Moving to a Team plan is different: a user who does so after December 21, 2026 at 10am PT may lose the offer.